`BinaryContent` is the type that carries file data for a Claude Files API upload in the Anthropic C# SDK (`client.Files`, SDK 12.41.0 or later). It has implicit conversions from `Stream` and from `byte[]`. Building one explicitly lets you set `FileName` and `ContentType` next to the `Stream`:

```csharp
File = new BinaryContent
{
    Stream = File.OpenRead("doc.pdf"),
    FileName = "doc.pdf",
    ContentType = new("application/pdf"),
},
```

This fragment is the `File` property of a `FileUploadParams`.